An alert meant to catch every failed tool-made model request in Claude for M365 traces should test for an error status or the `error.name` attribute on `agent.subagent_stream` spans. Some failures leave only those two signs, for instance a failed request by the check behind Word's `explain_edits` tool. Just two kinds of failure, those of slide workers' requests in PowerPoint and of a slide's visual check, add the span event named `exception`.